**The `FRONTMATTER` sed pattern**

`FRONTMATTER=$(sed ...)` is the bash line that the plugin-settings skill (plugin-dev toolkit, anthropics/claude-plugins-official) gives for extracting YAML frontmatter from a Claude Code plugin's `.local.md` settings file. Frontmatter is the block of key-value settings between `---` markers. The command prints the lines between those markers, deletes the marker lines themselves, and stores the result in the variable `FRONTMATTER`. `$FILE` holds the path of the settings file.

```bash
# Extract frontmatter
FRONTMATTER=$(sed -n '/^---$/,/^---$/{ /^---$/d; p; }' "$FILE")
```